**Our lab ran `claude-science` on a Linux server. That's a server product, so the desktop app closure doesn't apply to us, right?**

It does apply. Despite its name, the Claude Science desktop app covered two setups: a separate app running on a user's own computer, and the version run on a Linux server with the `claude-science` command. Your server installation counts as the desktop app, and that app has closed. Access ended on December 16, 2026, or on January 8, 2027 for Enterprise. The current Claude Science is part of Claude, where it adds tools for scientific research to chats on web, desktop, and mobile.